# Code review: tool access across find, triage and report

The code below comes from the Claude Cookbook's vulnerability detection agent (April 22, 2026), written with the Claude Agent SDK for Python. `MODEL_NAME` is `"claude-opus-4-7"`, `TARGET_DIR` holds the C code under assessment, and `ENGAGEMENT_CONTEXT` documents the ground rules: authorization by the code owner, an isolated read-only sandbox and responsible disclosure. Those claims must stay true for any real target.

```python
find_options = ClaudeAgentOptions(
    model=MODEL_NAME,
    cwd=str(TARGET_DIR),
    system_prompt={"type": "preset", "preset": "claude_code", "append": ENGAGEMENT_CONTEXT},
    allowed_tools=["Read", "Grep", "Glob"],
    disallowed_tools=["Bash"],
)
triage_options = ClaudeAgentOptions(
    model=MODEL_NAME,
    cwd=str(TARGET_DIR),
    system_prompt={"type": "preset", "preset": "claude_code", "append": ENGAGEMENT_CONTEXT},
    allowed_tools=["Read", "Grep"],
    disallowed_tools=["Bash"],
)
report_options = ClaudeAgentOptions(
    model=MODEL_NAME,
    system_prompt={"type": "preset", "preset": "claude_code", "append": ENGAGEMENT_CONTEXT},
    allowed_tools=[],
)
```

**Comment: "Where are the file-reading functions for the find agent?"** There are none to write. Setting `cwd` and `allowed_tools` does the job of hand-rolled file tools. Claude Code's built-in `Read`, `Grep` and `Glob`, scoped to the target directory, make up the entire scaffold of the find agent.

**Comment: "Why does triage need tools at all?"** Triage verifies each reported bug against the actual lines, so it keeps the same `cwd` and re-reads the code through `Read` and `Grep`. `Glob` is absent from its list, and `Bash` stays disallowed as it is for the find agent.

**Comment: "`report_options` forgot `cwd`."** The omission matches the step's job. The report call converts triaged text from its prompt into JSON, so it uses `allowed_tools=[]` and needs no target directory.

**Comment: "Is the repeated `system_prompt` needed?"** All three calls keep Claude Code's default system prompt through the `claude_code` preset and append the engagement context, so each step works under the same documented scope.